**A Claude Code crash that blames Bun, or prints no report at all**

If Claude Code's executable file becomes unreadable in the middle of a session, the resulting `Bus error` may come with a crash report from the runtime or without one. Silence happens when even the code that prints the report couldn't be read. When a report does appear, it attributes the failure to Bun, but in this case the real origin is the file that could no longer be read. The text to recognize is `panic(main thread): Bus error at address` together with `oh no: Bun has crashed. This indicates a bug in Bun, not your code.`